User profile management is available on Claude Models on Google Cloud (Anthropic managed), with one condition and one gap. The condition concerns how calls are made: use the latest SDK client or the organization-level base URL, because older clients fail. With that in place, an application can create a profile, retrieve it, list profiles and update one. The gap is delete, which Anthropic's documentation does not list for this platform, so code should not assume the operation exists there.